A freight routing tool has a "resume" button that resends the conversation as it stands whenever Claude's plan stops early. On a route with many stops, pressing it produces this from the Claude API:

```text
messages.{i}: The final block in an assistant message cannot be `thinking`.
```

The earlier reply ended with a `stop_reason` of `max_tokens` while Claude was still reasoning, so it held only a thinking block. This 400 `invalid_request_error` means that the request ends with an assistant message whose last block is thinking, which often comes from a response that was cut off.

The button can do either of two things. It can add a `user` message after the assistant message. It can also remove the cut-off message and send the request again with a higher `max_tokens`, the limit that thinking and text share.